An analyst's report is meant to match Anthropic's style, and its diagram needs three highlight colors in order of importance. Which comes first? The brand-guidelines skill in the GitHub repository anthropics/skills, which holds instructions for applying Anthropic's official colors and typography, ranks three accent colors and gives a hex code for each. Orange, `#d97757`, is the primary accent. Blue, `#6a9bcc`, is the secondary accent, and Green, `#788c5d`, is the tertiary accent. The skill lists these accents separately from the four main colors (Dark, Light, Mid Gray and Light Gray), which cover text, backgrounds and secondary elements. Going by that ranking, the analyst would put `#d97757` on the most important item, `#6a9bcc` on the next and `#788c5d` on the third.